Suppose an MCP server moves to a new URL, or an OAuth app gets a different client ID. In Claude Managed Agents vaults, the beta store for per-user credentials, an update to the existing credential cannot make that change. The procedure is to archive the old credential and then create another with the new value. This applies to every field that is locked after creation, a group called the structural fields: `client_id`, `token_endpoint`, `secret_name` and `mcp_server_url`.